Choosing a credential for the Claude API's organization webhooks beta comes down to three options: a personal or service account key scoped to the organization, an access token carrying the `org:admin` scope, or an Admin API key. The `org:admin` scope alone doesn't guarantee access, since a token tied to a non-default workspace is shut out of all endpoint management under `/v1/organizations/webhooks`. If you want one credential that can perform the full set of endpoint management requests, use the Admin API key.